**Reconciliation memo: why two reports give different totals for CC-4410**

*Issue.* Two colleagues at a Claude Enterprise organization pulled figures for cost code `CC-4410` from the Usage and Cost Analytics API. One reported $200 USD and the other $250 USD.

*Finding.* Both figures are correct, because they come from different reports. A claude.ai project has the tag `cost_code` set to `CC-4410` and cost $200 USD. A chat outside that project carries the same tag and cost $50 USD. The report by project tag shows $200 USD for the code and lists the remaining $50 USD with no value. The report with chat and session tags, a beta for eligible Claude Enterprise organizations, adds the two and shows $250 USD.

*Underlying rule.* When chat and session tags are included, usage inside a project is credited to the project's value, and usage elsewhere is credited to the value on its own chat or session. Sessions here are Claude Code and Cowork sessions.

*How to see the project share.* Group by `tags.claude_apps[cost_code]` and also by `claude_project_id`. For each value, sum the rows that have a project ID. For `CC-4410`, that sum is the project's $200 USD.

*Recommendation.* The department behind `CC-4410` is charged for its usage and does some work outside projects, which is a case that chat and session tags are meant for. The same report type helps identify who has usage not assigned to any department. A team that wants to count project tags alone should keep using the report by project tag.